A single assistant message can both update the user and signal that nothing is left to do for now. In a Messages API conversation with async tools, `claude-opus-5-6` has been told that its `run_tests` call (`toolu_01`) is still running. It writes "The tests are running." and adds a tool call with no arguments and a separate ID, `toolu_02`. That call goes to the wait tool, named `wait`, which the request declared in `tools`.

```json
[
  { "type": "text", "text": "The tests are running." },
  { "type": "tool_use", "id": "toolu_02", "name": "wait", "input": {} }
]
```